PDB entry 4ZQK is an X-ray structure, at 2.45 Å, of human PD-1 in complex with human PD-L1. Its PD-L1 chain covers the IgV design construct and uses UniProt numbering. The Binder Gauntlet sample in Anthropic's life-sciences repository fetches it as `target/4ZQK.cif` and gives it two jobs. One is choosing the binding site, which is the footprint of PD-1 on PD-L1. The other is supplying the natural-partner positive control, taken from the PD-1 chain.